On Claude Platform on AWS, the beta Get Compliance Settings endpoint is called at a regional host, `aws-external-anthropic.$AWS_REGION.api.aws`, with a SigV4-signed request. curl signs it through `--aws-sigv4`, using the AWS access key ID and secret access key given in `--user`. Two more headers carry the session token and the workspace ID.

```bash
curl https://aws-external-anthropic.$AWS_REGION.api.aws/v1/organizations/compliance_settings \
    -H 'anthropic-version: 2026-10-21' \
    --aws-sigv4 "aws:amz:$AWS_REGION:aws-external-anthropic" \
    --user "$AWS_ACCESS_KEY_ID:$AWS_SECRET_ACCESS_KEY" \
    -H "x-amz-security-token: $AWS_SESSION_TOKEN" \
    -H "anthropic-workspace-id: $ANTHROPIC_AWS_WORKSPACE_ID"
```